Effort, set through `output_config.effort`, is the control for how much thinking Claude Haiku 5.5 does. It works with the `thinking` field left out or set to `{"type": "adaptive"}`:

```json
"thinking": { "type": "adaptive" },
"output_config": { "effort": "medium" }
```

A lower level makes Claude Haiku 5.5 think less, and it can skip thinking altogether on simpler requests. Lower levels suit code that ran Claude Haiku 4.5 without thinking, or with a small budget in order to save tokens.